How does a warehouse's pallet-locating assistant know when to quit? Its developer currently runs exactly three rounds with the Claude API, which wastes calls on easy questions and cuts harder ones short.

A hand-written agentic loop, which repeatedly calls the API and runs requested tools, should be steered by the response's `stop_reason` field. The value `"tool_use"` means Claude has requested tools: run them, append the results and call again. Any other value ends the loop. In this Python version, `run_tool` is the warehouse's own function:

```python
response = client.messages.create(
    model="claude-opus-5-6", max_tokens=1024, tools=tools, messages=messages
)

while response.stop_reason == "tool_use":
    tool_results = [
        {
            "type": "tool_result",
            "tool_use_id": block.id,
            "content": json.dumps(run_tool(block.name, block.input)),
        }
        for block in response.content
        if block.type == "tool_use"
    ]
    messages.append({"role": "assistant", "content": response.content})
    messages.append({"role": "user", "content": tool_results})
    response = client.messages.create(
        model="claude-opus-5-6", max_tokens=1024, tools=tools, messages=messages
    )
```

The number of rounds now follows what each question requires.